**I assumed Inspector Core would be merged straight into `main` of the MCP Inspector repo. Is that the plan?**

No. The Inspector V2 Working Group charter names `v2/main` as the branch in `modelcontextprotocol/inspector` where Inspector Core is to be merged, with a target of the end of Q2. Inspector Core is the shared-code architecture that gives all Inspector front-ends common MCP and protocol interfaces. Merging alone doesn't satisfy the criterion, because Core must also work end-to-end with the Web UI, the browser-based inspector built on Mantine and TypeScript. The `main` branch is where the existing Inspector lives, and that code is planned to move to a `v1.x` branch by the same deadline.